`messages/count_tokens` is Claude's token counting endpoint, and its input format mirrors the one used to create a message. A request can carry a system prompt, tools, images and PDFs. Images and PDFs have to be base64-encoded, because `image` or `document` blocks with a `url` or `file` source produce an `invalid_request_error` here. The response holds the total number of input tokens:

```json
{ "input_tokens": 14 }
```

Server tools other than the advisor tool, along with the MCP connector, are also refused by this endpoint.